# Two stop reasons, one unfinished advisor call

In the Claude Messages API, the advisor tool (beta, header `advisor-tool-2026-03-01`) runs on the server: the executor model emits a `server_tool_use` block, and the advisor model's answer follows as an `advisor_tool_result`. A call is *pending* when a response ends with the first block present and the second missing. This happens in two situations, and `stop_reason` tells them apart.

| | `pause_turn` | `tool_use` |
| --- | --- | --- |
| Situation | The response paused before the advisor call ran | The executor also called one of your own tools in that turn |
| What you send | The assistant message, content unchanged; no user message or `tool_result` is needed | Your `tool_result` blocks, as usual |
| What the API does | Runs the pending call and continues the executor's turn | Runs the pending call at the start of that next request |

After `pause_turn`, the `server_tool_use` block stays in the appended message, and the request repeats the same advisor tool and beta header. The resumed turn may pause once more, in which case the step is repeated.

One rule spans both columns: while a call is pending, the advisor tool belongs in `tools`. A resume request that leaves it out is rejected with a 400 `invalid_request_error`, because the API has no definition to run the pending block against.

Resumable Messages, a separate beta feature, changes the `pause_turn` column. A request that enables it is continued with the paused response's resumption token, and a continuation request that has the feature enabled but carries no token can return a 400 error.